A parking-garage operator's signage-text generator is about to ship on Cloud Run. Its developer keeps scrolling through Google Cloud settings in search of a switch that turns on signed proof of identity, which the service will present when it calls the Claude API.

No switch is needed. For Workload Identity Federation (WIF), which exchanges a Google-signed identity token for a short-lived Claude API access token, the Google-side preparation on Cloud Run is to deploy with a dedicated, user-managed service account:

```bash
gcloud run deploy my-service \
  --service-account inference-worker@my-project.iam.gserviceaccount.com
```

Google issues identity tokens automatically to any workload with an attached service account, so nothing else has to be enabled. Cloud Functions, App Engine and Compute Engine (GCE) work the same way: attach the account to the service or instance. Google Kubernetes Engine (GKE) differs slightly, since it involves GKE Workload Identity and an annotation on the Kubernetes service account.